**Making Claude's reply fit the code that reads it**

Code that consumes a model's reply is often written for one particular JSON layout, such as a product record with a title and a price. Claude Platform has a feature for this need: the developer describes the layout as a JSON schema, supplies that schema, and Claude's response is made to follow it. The feature's name is structured outputs.